**Polling for self-hosted work with AWS credentials**

An AWS access key, secret key and session token, together with a region and a workspace ID, are what a SigV4-signed curl request uses to poll a self-hosted environment's queue at the host `aws-external-anthropic.$AWS_REGION.api.aws`.

```bash
curl https://aws-external-anthropic.$AWS_REGION.api.aws/v1/environments/$ENVIRONMENT_ID/work/poll \
    -H 'anthropic-version: 2026-10-21' \
    -H 'anthropic-beta: managed-agents-2026-04-01' \
    --aws-sigv4 "aws:amz:$AWS_REGION:aws-external-anthropic" \
    --user "$AWS_ACCESS_KEY_ID:$AWS_SECRET_ACCESS_KEY" \
    -H "x-amz-security-token: $AWS_SESSION_TOKEN" \
    -H "anthropic-workspace-id: $ANTHROPIC_AWS_WORKSPACE_ID"
```

That is the Claude Platform on AWS form of the beta Poll for Work endpoint. It serves as a reference, because the pre-built environment worker shipped with the SDKs and CLI does the polling.